**Finding out why a test span was not delivered**

Messages such as `timeout`, `TLS failure` or `HTTP error (status 403)` tell the caller why a telemetry destination test in the Claude API failed. A status code appears in the message whenever the destination sent one back. The wording follows the same form as the destination's `delivery_health.last_error`. These messages are found in the `error` field of the response's `result` when `result.type` is `failure`.